On a whiteboard, the developer of a yacht-provisioning assistant sketches a state machine. The goal is to let Claude's server remember the growing grocery discussion, and the question is how many kinds of request the code must build.

Message threads, a beta of the Messages API (header `message-threads-2026-08-12`), need three:

- **Create** opens the thread. It carries the full conversation, `system` and `tools`, plus `"thread": {"type": "create"}`.
- **Continue** handles later turns. It carries only the new messages and `"thread": {"type": "continue", "previous_message_id": "<previous id>"}`, where the value is the `id` of the previous response.
- **Replay** is the recovery. When the API can no longer continue the thread, a continue request returns a 404 with the code `thread_not_found`. The app then sends another create with the full conversation, new messages included, along with `system` and `tools`.

Replay needs the app's own copy of every message.